`view` and `create` are two commands of `text_editor_code_execution`, the file sub-tool of the Claude API's code execution tool. `view` needs a `path`, and its result reports `file_type`, `content`, `num_lines`, `start_line`, and `total_lines`. `create` needs a `path` plus `file_text`, and its result reports `is_file_update`, which indicates whether the file existed beforehand. The `input` of a `create` call:

```json
{"command": "create", "path": "new_file.txt", "file_text": "Hello, World!"}
```